Deciding on a claude.ai upload doesn't require the organization's AI security server to receive the file's content. With **Send file content** off, the request that the server gets, the file frame, omits the content but still includes the metadata and the sensitivity labels that Anthropic has read. This lets security teams using Inference hooks file checks (beta, Claude Enterprise) base a verdict on Microsoft Purview sensitivity labels (MIP labels) rather than on an inspection of the full file.